After a costly month, the head of operations at an architecture firm asks her developer, Yusuf, to script a cap on Claude spending. She also wants a way to review the caps in place and remove one that is no longer needed.

The Claude API calls such a cap a spend limit and manages it through four organization endpoints:

```
POST   /v1/organizations/spend_limits
GET    /v1/organizations/spend_limits
GET    /v1/organizations/spend_limits/{spend_limit_id}
DELETE /v1/organizations/spend_limits/{spend_limit_id}
```

Set Spend Limit is the POST on the collection path. List Spend Limits is the GET on the same path, and it returns the organization's spend limits. The other two take an ID in the path: Get Spend Limit retrieves one limit, and Delete Spend Limit removes it. Yusuf's script sets a limit with the first call, reviews all of them with the second, and uses `spend_limit_id` whenever it inspects or deletes a specific one.